Because the Claude API performs context editing on the server, an application's own copy of the conversation doesn't show what was removed. The response supplies that information: it lists the strategies that were applied, each with its `type` and counts of what it cleared. To inspect a request made with the `context-management-2025-06-27` beta header, read the `applied_edits` array under the `context_management` response field. This JSON excerpt reports a pass of thinking block clearing:

```json
{
  "context_management": {
    "applied_edits": [
      {
        "type": "clear_thinking_20251015",
        "cleared_thinking_turns": 3,
        "cleared_input_tokens": 15000
      }
    ]
  }
}
```